Some platforms offering Enterprise Frontier Safeguards (EFS) can do without both the eligibility list and the matching script that standard onboarding relies on. The condition is that Anthropic has informed the platform that its customers apply directly. In that case the platform skips the usual first three steps (eligibility check, user profile creation and marking, approval wait) and follows the separate procedure for onboarding a customer who applies to Anthropic.